A freelance developer is quoting a job for a recruiting agency that wants its Zoom Phone call records to appear beside candidate profiles. Before estimating, he wants the full set of permissions that Zoom names for call records.

The classic OAuth scopes reference in the oauth skill of the Zoom plugin (`partner-built/zoom-plugin` in `anthropics/knowledge-work-plugins`) lists five call log scopes, each a permission that an app can request:

```
phone_call_log:master
phone_call_log:read
phone_call_log:read:admin
phone_call_log:write
phone_call_log:write:admin
```

They differ in reach and in action. The plain `read` and `write` scopes concern the user's own information, the two `admin` scopes concern all users, and `master` concerns all subaccounts. The reference describes the `read` scopes as viewing, and it describes the `write` scopes and `master` as viewing and managing.